**We store Claude conversations and may replay them on Amazon Bedrock or under another account. Do the thinking blocks stay usable?**

Changing platforms is fine in itself, because a thinking block's `signature`, the encrypted copy of the full thinking, works across platforms. Accounts are a different matter. For some models, a block works only in the account that generated it or in an account linked to that one.

A second limit applies on models with preserved thinking. There, each block is also bound to what preceded it in the request: the system prompt, the tools, and the earlier messages. If your replay pipeline rewrites any of those, keep in mind that the stored blocks are tied to the originals.